Before designing her own coding assistant on the Claude API, a platform engineer named Ingrid wants a proven example of a good tool set. Her draft list is full of task-specific actions, and she is unsure how general each tool should be.

Claude Code is the example to study. It shows the principle that an agent, which is Claude combining tools toward a goal, works best with reasonably abstract tools. Claude Code's generic, flexible tools include:

- `bash` runs any command.
- `read` reads any file.
- `write` creates any file.
- `edit` modifies files.
- `glob` finds files.
- `grep` searches file contents.

None of these is tied to one programming task. Ingrid can model her set on them, offering general abilities to find, search, read, create and change files and to run commands, and let Claude combine them into larger jobs.